`openssl version` shows whether a terminal is suitable for the HTTPS server check that prepares Claude for Government and Claude Desktop on third-party (3P) for the Claude Desktop older-servers change.

```bash
openssl version
```

The check needs a Bash terminal in which this output starts with `OpenSSL` and shows version 3 or later. On Windows, use Git Bash or Windows Subsystem for Linux (WSL). On macOS, install OpenSSL first, because the built-in `openssl` is LibreSSL, which can give wrong results.